**Q: New to this. Should I test the Cookbook's `scheduled_review.py` before adding it to cron, and does it matter which account I use?**

Yes to both. Run the Python Claude Agent SDK reviewer once by hand from its service directory, pointed at your repository:

```bash
cd /srv/reviewer && . ./reviewer.env && .venv/bin/python scheduled_review.py /path/to/your/repo
```

This first run reviews cold, which means a full baseline review with no earlier session. It prints `REVIEW-RUN-COMPLETE: cold` and creates two things that every scheduled run resumes from: the `.last_review_session` file and the session transcript.

The account matters because the transcript lives under the home directory of the user who ran the command. Add the crontab entry as that same user. If the manual run exits 1 with `error_max_budget_usd`, raise `FIRST_RUN_BUDGET_USD` before scheduling.